**If a plugin matches my work, does Claude Code just install it?**

Our admin allowlisted a marketplace that uses relevance signals. Will plugins start appearing in my setup without me asking?

They won't, because Claude Code doesn't install a suggested plugin automatically. A relevance signal is a pattern in the plugin's marketplace entry that gets tested against your session. When one matches and you don't already have the plugin installed, Claude Code suggests it. While Claude is responding, a spinner tip containing the `/plugin install` command appears below the spinner. The plugin is also pinned to the top of the list in the `/plugin` Discover tab. Running the install is left to you.